**`Ctrl+T`, `Shift+↑`/`Shift+↓`, `Ctrl+R` and header `Enter`**

`Ctrl+T` in Claude Code's agent view pins a session to the top within its group and keeps its process running while idle. `Shift+↑` and `Shift+↓` reorder sessions, and `Ctrl+R` renames one. `Enter` on a group header collapses that group, except while a filter is active, when every group stays expanded. Agent view is the list of background sessions opened with `claude agents`; it is in research preview, so shortcuts may change.